A `span.outcome_evaluation_start` event in Claude Managed Agents (beta) looks like this:

```json
{
  "type": "span.outcome_evaluation_start",
  "id": "sevt_01def...",
  "outcome_id": "outc_01a...",
  "iteration": 0,
  "processed_at": "2026-03-25T14:01:45Z"
}
```

The session emits it once the grader, which checks the agent's artifact against the outcome's rubric, starts an evaluation over one iteration loop. Its `iteration` field is a revision counter indexed from zero. The value `0` shown here denotes the first evaluation, `1` denotes the re-evaluation after the first revision, and the count continues from there.